If a Claude Files API response carries an expiry value for some files and omits it for files that never expire, check the request's headers. Requests on the old beta path receive the value only when an expiry was set. To use expiry from C#, go through `client.Files` without a beta header (SDK 12.41.0 or later) and read `ExpiresAt` on the returned `FileMetadata`, where `null` stands for no expiry. The header responsible for the omission is `files-api-2025-04-14`.

```csharp
AnthropicClient client = new(); // no beta header

FileMetadata file = await client.Files.Upload(new FileUploadParams
{
    File = File.OpenRead("report.pdf"),
});
Console.WriteLine(file.ExpiresAt is null);
```